**Q: When did Warp stop being just a terminal, and what changed in the product?**

The shift began in 2024. That year Warp started evolving its flagship product from a terminal into an agentic development environment, which is a workbench for running, managing and scaling agents. Anthropic's Warp case study lists the work involved: the team optimized the Warp Agent, its own coding agent, for complex coding tasks, and it added support for multi-agent workflows and code editing directly into the terminal. Warp had launched in 2021 with a focus on improving the terminal's fundamental UI, and the environment it is building remains grounded in its open-source terminal.